**I started the session tool runner for Claude Managed Agents in Python and my custom tools work, but I see none of the agent's replies. Did I misconfigure it?**

Nothing is misconfigured, because showing messages isn't the runner's job. The session tool runner, `client.beta.sessions.events.tool_runner()`, does three things for you: it runs custom tool calls that are allowed, it sends their results, and it reconnects.

It doesn't show you the agent's messages, and it doesn't send tool confirmations. Both remain with your code, so run the runner beside your own event loop. That loop streams the session's events, prints the text blocks from `agent.message` events, and answers paused calls (those with `evaluated_permission == "ask"`) by sending `user.tool_confirmation` events. Use the latest SDK, since an older runner can run a call that was denied.